marketing-monday, the weekly growth briefing skill in Anthropic's Small Business plugin, delivers its merged brief in the owner's stored format in addition to the chat page, and it never defaults to a markdown file. Claude is directed to check `Output preference` in the `## Business context` block, following a shared style rule kept in `shared/artifact-style.md`. When the preference is "Best for skill," the skill uses the visual artifact, an HTML page, because "a weekly brief is scanned, not filed."